**Weather charts straight from the web**

A sailing club app summarizes pressure charts that a forecaster publishes online. Callum's server currently fetches each chart, encodes it, and pastes the long string into a request to `claude-opus-5-6`.

The Claude API can read an image from its web address. In the `image` content block, Callum uses the `url` source type instead of `base64` and references the hosted chart, which removes his download-and-encode step.

Two conditions apply. First, an organization admin must not have turned off **Allow images and PDFs by URL** on the Claude Console's **Capabilities** page. It is on by default, but when it is off, a Messages API request with a `url` source fails with `organization_media_urls_disabled`. Second, the platform matters: Amazon Bedrock and Claude Models on Google Cloud (Google managed) accept only base64-encoded sources, so his old code would still be needed there.